Yesterday Ben's payments module was checked against the old code. This morning he re-ran its tests, the reports changed, and he planned to start on the next module. The progress display now sends him back to payments instead.

This is how the live progress pane of Claude Code's code-modernization plugin (early access) treats a check that may be out of date. A built module whose notes or test reports changed after its check reads `changed since verified`. A built module that nothing has checked reads `not verified yet`. In both cases the next step the pane shows is the verify command for that module, `/code-modernization:modernize-verify`, before the next module is started. Ben's fresh test reports are what triggered the label.